**Q: I saw a CrowdSec entry in the Claude plugin marketplace. What is it, exactly?**

The CrowdSec plugin in the Claude marketplace is an operational skill, meaning it is aimed at the practical work of running CrowdSec: installing it, configuring it, operating it and debugging it. Its listing describes it as "an operational skill that turns Claude into a hands-on CrowdSec operator." The software it works on is the CrowdSec Security Engine, and the listing's summary names cscli, LAPI/CAPI, the hub and bouncers among the areas it handles. You use it by describing what you need in natural language, for example "Install CrowdSec and set up the nginx bouncer".